# Five misconceptions about mid-conversation changes in the Claude Messages API

A mid-conversation system message is a `role: "system"` entry appended to `messages`; it is stable. Mid-conversation tool changes, which are in beta and need a beta header, place `tool_addition` and `tool_removal` blocks inside such a message. Both are available on models such as `claude-opus-5-6` and `claude-haiku-5-5`.

**"A declared tool stays hidden until I add it."** The default is the opposite. Each entry in `tools` is offered from the start of the conversation. Only an entry declared with `defer_loading: true` is withheld until a `tool_addition` block surfaces it.

**"Removing a tool is final."** A later `tool_addition` re-offers a tool that `tool_removal` withdrew.

**"A tool change and an instruction need two messages."** One `content` array can hold tool-change blocks together with `text` blocks, and the change applies from that position forward. The message still has to satisfy the placement rules for mid-conversation system messages, and it is not allowed directly after a paused turn.

**"MCP tools are all or nothing."** For MCP connector tools there are two reference types. `mcp_toolset_reference` takes `server_name` and covers a whole toolset. `mcp_tool_reference` takes `server_name` plus `name` and covers one tool.

**"Any Bedrock call will accept a system message in `messages`."** On Amazon Bedrock's `bedrock-runtime`, InvokeModel supports mid-conversation system messages and Converse does not. The feature is also stable on the Claude API, Amazon Bedrock, Claude Platform on AWS, Microsoft Foundry, and both the Anthropic managed and Google managed forms of Claude Models on Google Cloud.